**Change advisory: risk detection actions with no rollback plan**

Our change template asks for a rollback step. Two operations in risk detection, the feature that reviews sessions in self-hosted Claude Managed Agents, have none.

**1. Setting `risk_detection.retention_age`**

*Baseline.* Reviews live in our database with no expiry, and they remain even after the reviewed session is deleted. The setting has no default value, and without one nothing gets deleted.

*Effect.* The value says how long reviews and past checks are kept. Deletion begins roughly a minute after the change is applied and is permanent. Turning risk detection off doesn't halt it.

*Short values.* What happens below `672h` depends on `risk_detection.serve`, the setting that controls whether the server offers the feature:

- Set to `true` by us: the server doesn't start.
- Not set, on a server that offers risk detection: the server substitutes `672h` and deletes data anyway.

Reviewers should note which state applies. An unset `serve` means that the feature is offered if the server can run it, and `false` turns it off. An explicit `true` also prevents startup on a server set up for several tenants, or when the `mail` section has only one of `mail.username` and the password.

**2. Using Dismiss session**

*Who.* The `admin` role only. A `developer` or `user` has to ask an administrator.

*Effect.* The session's flag disappears for every member of the workspace. No undo exists, although a later review may flag the same session again.

A request for either operation should state the exact retention value or session, since neither the deletion nor the dismissal can be reversed afterward.